**Bedrock access for developers who already use the AWS CLI**

Developers who work with the AWS CLI can have Claude Desktop on 3P reach Amazon Bedrock through a profile in their AWS config, with each person identified in CloudTrail. Two things must be on the machine: AWS CLI v2 and a `~/.aws/config` file, which IT is able to push out itself. An expired session is handled by the app, which runs `aws sso login` on the user's behalf. This is the named profile approach, and its key is `inferenceBedrockProfile`.